**`file_not_downloadable`**

`file_not_downloadable` is an error code that the Claude API's Download File endpoint can return, and it comes with HTTP status 400. Download File is the beta Files API endpoint `GET /v1/files/{file_id}/content`, which downloads a file's content. The code appears in the response body as the value of `error.details.error_code`. It is one of six codes specific to this endpoint.